"How bad is it, really?" an engineering manager asks Sofia, who handles support for an inventory app. Her answer, that customers are frustrated, gives him nothing to rank against his other work.

The customer-escalation skill in Anthropic's customer-support plugin quantifies business impact along five dimensions in its third step. Breadth asks how many customers or users are affected and whether that number is growing. Depth separates being blocked from being inconvenienced. Duration covers how long the issue has been going on. Revenue looks at ARR (annual recurring revenue) at risk and pending deals affected. Time pressure asks whether there is a hard deadline.

Sofia runs `/customer-escalation` with a description of the problem, and the resulting escalation brief has an Impact section that she can put in front of the manager.